**Replace first, scrub second**

Order matters when the text to be removed is what a memory holds right now. In Claude Managed Agents memory stores (beta), update the memory so that a fresh version takes over, or delete the memory entirely, and only then scrub the previous version. The reason is a restriction on redact: it cannot target the current head, meaning the newest version, of a live memory. The Python sequence below keeps the memory and replaces its content.

```python
client.beta.memory_stores.memories.update(
    mem.id,
    memory_store_id=store.id,
    content="Always use 2-space indentation.",
)
client.beta.memory_stores.memory_versions.redact(
    version_id,
    memory_store_id=store.id,
)
```

`version_id` refers to the version that was replaced.